`match.claims` and `match.audience` are the parts of an Anthropic federation rule that identify an Azure managed identity calling the Claude API. Under `claims`, `oid` holds the identity's object ID and `tid` holds the Microsoft Entra tenant ID. For v2.0 tokens, `audience` is the client ID of the audience app registration, the `<APP_ID>` GUID. Take it from the `aud` claim of a decoded token so that it is exact.

```json
"match": {
  "audience": "<APP_ID>",
  "claims": {
    "oid": "9f8e7d6c-1a2b-3c4d-5e6f-...",
    "tid": "<TENANT_ID>"
  }
}
```